**Two MCP config files, one Claude Code session?**

*I keep my MCP servers in separate JSON files. Do I have to merge them? Also, how do I back out of an MCP sign-in I started by mistake?*

Merging isn't needed. Claude Code 1.0.73 (August 11, 2025) added support for passing several MCP (Model Context Protocol) config files to the `--mcp-config` flag, listed one after another:

```
claude --mcp-config file1.json file2.json
```

Your second question was handled in the same release. From 1.0.73, pressing Esc canceled an MCP OAuth authentication flow, which is the sign-in process you started. Both changes shipped on the same date, so an installation older than 1.0.73 predates both.